**Q: I'm planning a long-term team workflow around Advisor in Claude Code. Which providers support it?**

Before building on it, know that Advisor is deprecated and turns off starting in January 2027, so it can't anchor a long-term workflow.

Until then, availability depends on the provider. Advisor works with a Claude subscription and with the Anthropic Console. It also works on Claude Platform on AWS and on Google Cloud (Anthropic managed), provided you run Claude Code v2.1.300 or later.

It is unavailable on Amazon Bedrock, Google Cloud (Google managed), and Microsoft Foundry. Watch the similar names: Claude Platform on AWS supports Advisor while Bedrock doesn't, and of the two Google Cloud offerings only the Anthropic-managed one does.